Rosa runs finance for a small catering company. She keeps last quarter's revenue workbook in a shared folder and asks Claude, from the PowerPoint sidebar, to pull the totals into her board slides. The workbook is closed, so the numbers never arrive.

The feature she is using is working across Microsoft 365 apps with the Claude for M365 add-ins, which lets Claude read from one app and make changes in another. Its reach is limited to files that are currently open in Excel, PowerPoint, or Word. A workbook sitting closed on disk is out of reach for both reading and writing.

Rosa opens the revenue workbook in Excel, makes sure the Claude add-in is active there with "Let Claude work across files" turned on, and asks again. The feature requires a Pro, Max, Team, or Enterprise plan and signing in directly with a Claude account.